Every time a data analyst named Devraj splits a topic out of a long Slack thread, he writes a three-paragraph recap first so that Claude and his colleagues know what was already decided. It takes him ten minutes and he usually forgets a detail.

He can drop the recap by using `!fork` in Claude Tag, the version of Claude that works in Slack. A forked thread begins with the original thread as its background, so no one has to explain the context again. Devraj only states the next task, from inside the thread Claude is part of:

```text
@Claude !fork draft a query plan for the churn metric we agreed on
```

The phrase "we agreed on" makes sense in the new thread because the earlier discussion comes along as background. The command works only when the original thread is in a public channel.